**A blank rectangle where the web page should be**

While building a booking form in a Code session in Claude Desktop, a front-end developer named Idris sometimes saw an empty white area where his page should have rendered. He couldn't tell whether his code was broken or the page simply couldn't be shown there.

Claude Desktop v1.21459.0 (2026-07-14) addressed this in the Code preview pane, the panel that displays web pages beside a coding session. The release added a browser-style address bar to the pane. It also replaced the blank page with a clear message when a page can't be displayed, along with an option to open the site in your browser. On that version, Idris reads the message, picks the open-in-browser option, and checks the booking form in his own browser.